Async tools are a stable feature of the Claude Messages API, available on select models such as Claude Opus 5.5. They let an application reply to a slow tool call immediately instead of holding the reply until the work is done. Claude continues working in the meantime, and the application delivers the tool's real result once it's ready. The feature addresses cases like a coding agent that starts a long test run: without async tools, Claude can't answer the user or do any other work until those tests finish.